**Does a file fetched with `client.Files.Download` have to land on disk first? I'd sometimes rather pipe it somewhere else in my .NET code.**

It doesn't have to. In the Anthropic C# SDK, you read the download as a stream and copy it with `CopyToAsync`, and the target can be any .NET `Stream`. The version that writes to disk looks like this:

```csharp
using var response = await client.Files.Download(parameters);
using var contentStream = await response.ReadAsStream();
using var fileStream = File.Open(path, FileMode.Create);
await contentStream.CopyToAsync(fileStream);
```

Here `parameters` is a `FileDownloadParams` with `FileID` set, and `path` is where the file goes. The response and both streams are each declared with `using`. To send the bytes elsewhere, replace `fileStream` with the other `Stream` and leave the first two lines unchanged.